While self-hosted Claude Managed Agents 0.20.0 is still up, check what you've used that an older release lacks, because those changes come before the redeploy. The checklist has five entries: the Files API, async tools, agents with the `multiagent_20261001` type, agents with advisors, and, for a return to 0.16.x or earlier, long Claude Haiku 4.5 sessions. One feature needs no edit but stops running until the next upgrade, and that is scheduled deployments.